**Is a static key the only way for a self-hosted Claude Managed Agents server to log in to our model gateway? We'd like something that expires.**

A static key is one of three options. With `inference.provider: gateway`, the required setting `inference.credentials.supplier` says where the gateway's credential comes from:

- `env` means one long-lived key.
- `oauth_exchange` means short-lived tokens.
- `azure` means Microsoft Entra ID tokens issued to the server's own Azure identity.

For short-lived tokens, choose `oauth_exchange`. It needs an HTTP callback that returns a signed assertion, configured under `inference.credentials.assertion`. The supplier setting has no default, so pick a value explicitly. Its environment variable is `CMA_INFERENCE__CREDENTIALS__SUPPLIER`.